On Amazon Bedrock, Enterprise Frontier Safeguards (EFS, in beta) is obtained through AWS. On Claude Models on Google Cloud (Google managed), it is obtained through the company's Anthropic account team, and a company with no account team contacts the Anthropic sales team at https://claude.com/contact-sales. One restriction applies to both platforms: for a company that has a Business Associate Agreement (BAA) with Anthropic, EFS is not currently available on either.